`createMcpHandler(createServer)` in the Model Context Protocol (MCP) TypeScript SDK v2 returns a web-standard handler that serves a server factory over the Streamable HTTP transport. To mount it in an Express app, `toNodeHandler` from `@modelcontextprotocol/node` adapts it. The adapted handler is attached to the `/mcp` route for all HTTP methods and receives the request, the response and the parsed body:

```typescript
const handler = createMcpHandler(createServer);
const app = createMcpExpressApp();
const nodeHandler = toNodeHandler(handler);
app.all("/mcp", (req, res) => void nodeHandler(req, res, req.body));
app.listen(3000, "127.0.0.1");
```